Sofia, a developer at an education publisher, has been comparing Claude models by hand, rewording her question a little each time. The results are hard to compare because too many things change between runs.

A fair comparison on the Claude API sends the same prompt with the same `max_tokens` and swaps only the `model` field. In Python, with `client` as her API client and `prompt` holding the test text:

```python
models = ["claude-haiku-4-5", "claude-sonnet-5", "claude-opus-5"]

for model in models:
    response = client.messages.create(
        model=model,
        max_tokens=300,
        messages=[{"role": "user", "content": prompt}],
    )
    print(model, response.usage)
```

The loop calls Claude Haiku 4.5, Claude Sonnet 5 and Claude Opus 5 in turn and prints three sets of numbers. `response.usage` gives the input and output tokens for each request, which is what the bill is calculated on. Sofia can watch latency as each call returns.